After signing a contractor out of her architecture firm's Claude Enterprise organization, security lead Hana wonders whether everything tied to him has actually stopped.

Not everything has. The beta Admin API call she used, `POST /v1/organizations/users/{user_id}/sign_out` with the `admin-user-sign-out-2026-10-08` header, ends the member's sign-in sessions and trusted devices on every browser and device. It also ends his OAuth tokens for the organization.

Three things survive the call, and Anthropic's Claude changelog says to check them separately:

- API keys
- cloud sessions that are already running
- scheduled routines

So Hana's follow-up is to look at each of those three for the contractor. A cloud session he started before the sign-out is not ended by it, and neither is a routine he scheduled or an API key.